A token count request on the Claude API can come back with HTTP status 429. Among the specific error codes of `POST /v1/messages/count_tokens`, exactly one uses that status, and it concerns a spend limit. A client that handles a 429 from this endpoint can check whether the body's `error.details.error_code` equals `enforced_spend_limit_reached`.